**Covering every AWS region in a Claude usage report**

An organization on Claude Platform on AWS with workspaces in several regions gets only part of its usage or cost from a single analytics call. The scope of each request is the set of workspaces in the called endpoint's AWS region, which means the report job must query every region's endpoint. No Admin API key is involved: calls to the beta Usage and Cost Analytics API use the base URL and authentication of Claude Platform on AWS. Both the usage and cost endpoints work there, and the AWS IAM actions that authorize them are `ListAccountUsage` and `ListAccountCost`.